**`pollIntervalMs` on a new task in cloud sessions and claude.ai chats**

`pollIntervalMs`, the millisecond gap that a Model Context Protocol (MCP) server requests between status checks on a task, has its own rules in Claude Code cloud sessions and claude.ai chats. For a new task, checks follow values from 1000 to 30000. Anything lower can be raised to 1000. With the field left out, checks come at most 10 seconds apart. A number above 30000 can be followed exactly as sent, which delays the result, so a server should not exceed 30000.